**If a Compliance API file delete fails with a plain 503, I can record the file as untouched, correct?**

Not for the new projects experience. On its project and file deletes, a 503 with no error code in `error.details.error_code` leaves the outcome unknown: the delete might have run in part or in full. This applies to these calls:

```text
DELETE /v1/compliance/apps/projects/{project_id}
DELETE /v1/compliance/apps/chats/files/{claude_file_id}
```

Handle it the way you would handle a timeout, and retry the request. Look for a code first, though. A 503 with `deletion_not_run` and `x-should-retry: false`, or one with `organization_data_location_unknown`, is a different case and is excluded from the Compliance API's usual retry-with-backoff handling for 503s.